**What each line protects: mutating a Claude Managed Agents reconnect in TypeScript**

SSE streams have no replay, so this routine recovers missed session events from history. `handle` is the application's event handler.

```ts
const seenEventIds = new Set<string>()
const stream = await client.beta.sessions.events.stream(session.id)

for await (const event of client.beta.sessions.events.list(session.id)) {
  if (!event.processed_at) continue                  // A
  seenEventIds.add(event.id)                         // B
  handle(event)
}

for await (const event of stream) {
  if (!('id' in event)) continue                     // C
  if (!seenEventIds.has(event.id)) {                 // D
    seenEventIds.add(event.id)
    handle(event)
  }
  if (event.type === 'session.status_terminated') break   // E
  if (event.type === 'session.status_idle' && event.stop_reason.type !== 'requires_action') break
}
```

Both SDK calls belong to the beta namespace `client.beta.sessions.events`. The `stream` call is awaited and yields live events, while `list` is looped over with `for await` and yields the complete history.

**Remove A.** A still-queued event in the history gets marked as seen. The stream sends that event once it is processed, and D would then keep it from `handle`.

**Remove B, or give each loop its own set.** The live loop no longer knows what the history covered, and an event present in both reaches `handle` twice.

**Remove C.** Live previews, which carry no `id`, fall through to an ID lookup that cannot apply to them. A and C are not interchangeable: A tests `processed_at` on history entries, and C tests for `id` on live ones.

**Remove D.** Deduplication is gone, with the same double handling as removing B.

**Move the two breaks at E inside D.** A terminal event may be listed in the history and then delivered live as well. Its ID is already in the set, so neither break is evaluated and the loop never exits.